Parsing, extracting, classifying, and splitting documents from within Claude each have tools with matching names in one marketplace plugin. The parsing names are `parseFile` and `parseWithLiteParse`, and the extraction names are `extractFile` and `generateExtractionConfig`. Classification and splitting appear as `classifyFile` and `splitFile`, and a further tool is called `estimateFileComplexity`. All seven belong to the LlamaParse plugin in the Claude marketplace.